Given nothing but transcripts, a subagent reviewing a Claude-powered bike-repair chatbot suggested editing a file the owner had ruled out, and chased quality when the goal was lower latency.

An analyzer in eval hill-climbing, the subagent that proposes each round's change, needs more than the previous round's train traces (train being the cases it may read). It also receives:

- the train rows of `results.jsonl`, showing every metric's per-case score
- the train rows of `trajectory/scores.tsv`, showing how each case moved across every prior round
- the current version of the artifact being iterated on
- the scope and off-limits list
- the metric this round targets

On round 1, the target is the stated goal together with the guardrail metrics that must hold. For the chatbot, that means latency as the target, quality as a guardrail, and the forbidden file named as off-limits.